**Q: My understanding is that Claude for Outlook's Graph token never leaves Outlook, so the consent step shouldn't change whether we use Bedrock, Vertex AI or a gateway. Have I got that right?**

Yes, according to Anthropic's claude-for-msft-365-install plugin. Claude for Outlook reads mail and calendar through Microsoft Graph, and the Graph token remains in the user's Outlook client. It is never sent to the gateway, and it is never sent to Anthropic. For that reason the Microsoft Graph admin consent is identical no matter which cloud serves the model. A Global Admin opens the Graph consent URL and clicks Accept, and this step is needed only when the Outlook manifest is being deployed.